**Q: Python SDK, Messages API. Where does effort go?**

Inside `output_config`. The effort parameter, which sets how many tokens Claude spends on a response, is the field `output_config.effort` on the request. This Python call runs Claude Opus 5.6 at `medium`:

```python
client = anthropic.Anthropic()

response = client.messages.create(
    model="claude-opus-5-6",
    max_tokens=4096,
    messages=[
        {
            "role": "user",
            "content": "Analyze the trade-offs between microservices and monolithic architectures",
        }
    ],
    output_config={"effort": "medium"},
)

for block in response.content:
    if block.type == "text":
        print(block.text)
```

The field is optional. A Messages API request that carries no effort value runs at the default level of whichever model it names, which for Claude Opus 5.6 happens to be `medium`.